**Code exchange outcomes for an already connected profile (Linked billing, Claude Platform beta)**

The code exchange, which completes a customer's approval, has three possible results when the user profile already has a connection to the customer's Claude organization in Linked billing (beta):

- `billing:attribution` approved again: the same connection ID, with a new access token.
- `billing:attribution offline_access` approved again: `invalid_grant`, and the connection is untouched.
- Different scopes approved: the earlier connection ends and a new one with a new ID replaces it.

Which result you get follows from comparing the scopes the connection holds with the scopes of the new approval.